**Q: Writing customer replies takes real judgment, so Henji in Shahboz Ibragimov's fleet must run on Opus, surely?**

Henji ran on Sonnet, the smaller model, as of the Anthropic Japan business development representative's October 16, 2026 post. He said that Henji, his reply-drafting agent, needs as much judgment as Sabaki, his lead-triage agent on the larger Opus model, because every customer's email is different. But Henji runs more often than any other agent, all through the working day, so running it on Opus every time would be the most expensive option. He therefore used the advisor strategy in Claude Managed Agents (beta): Henji ran on Sonnet and asked Opus for advice when it reached a decision that it couldn't make on its own.